The `~~product analytics` placeholder in Anthropic's product-management plugin stands for the product analytics tool a user connects. Two MCP servers are included for this category: Amplitude and Pendo. The plugin's CONNECTORS.md, in the anthropics/knowledge-work-plugins repository, names three more tools as other options for it, namely Mixpanel, Heap and FullStory.